**From no endorctl installation to a security scan**

Onboarding to Endor Labs from Claude Code begins with a check for whether endorctl, the Endor Labs CLI, is already installed. An automatic download happens only if the tool is missing. After that, the user's Endor Labs namespace is collected, authentication takes place, and security scans are run. This whole sequence is guided by the setup skill included in the Endor Labs Agent Kit plugin.